**How should I fetch a Zoom cloud recording once I have its `download_url`?**

Send an access token and follow redirects. The `build-zoom-rest-api-app` skill in the partner-built Zoom plugin for Claude warns that recording `download_url` values require Bearer token authentication and may redirect, and it says to always follow those redirects. Its example uses curl:

```bash
curl -L -H "Authorization: Bearer ACCESS_TOKEN" "https://zoom.us/rec/download/..."
```

The `-H` option supplies the `Authorization: Bearer` header, with `ACCESS_TOKEN` as a placeholder for your token. The `-L` option makes curl follow a redirect. Both parts are needed, since the URL requires authentication and may not be the final location of the recording.